A maintainer of a mapping library left a pull request open while waiting on a slow reviewer, and he wonders how long Claude will keep tending it. He started it with `/steward` in Claude Code, which begins a watch: Claude's ongoing work on checks, conflicts and review comments from his session. `/ship` starts the same kind of watch after its review.

The watch doesn't last indefinitely. It ends when seven days pass, when the pull request is merged or closed, or when PR Steward labels it. PR Steward is a separate agent that an organization sets up. Closing has an exception: a watch that can't see checks or comments can continue after he closes the pull request. Failures also matter, since an error, a declined prompt, or a usage limit can end a watch early.